**How is WRTN's character chat different from just reading a web novel or webtoon?**

The reader becomes a participant. On WRTN, the Claude-powered consumer AI platform in South Korea and Japan, users take an active part in dynamic stories instead of passively consuming web novels or comics. WRTN CPO and co-founder Djay Lee offered his own habits as an example in Anthropic's case study: "Before this product, I spent 20 to 50 bucks a month for web novels and webtoons. Now I just use the character chat because it writes endless stories just for you." That 20 to 50 dollars a month was Lee's personal spending, which he said he gave up in favor of the character chat.